Two documents in a deal folder give different figures for the same thing, and a third replaced an earlier number. An associate worries that any automated summary will blend them into one tidy answer with no trace of where it came from.

The knowledge-wiki quickstart in the anthropics/claude-quickstarts repository builds a wiki for agentic retrieval, meaning lookup done by agents, that keeps its sources and its conflicts. Provenance sits on every fact, so each entry shows its origin. Conflicts between documents stay conflicts, and superseded figures stay superseded.

The quickstart's README gives the reason for building a wiki at all: when agents search documents, every question starts from scratch, and the facts between documents aren't in any single passage. The quickstart reads the corpus once into plain markdown in a Claude Managed Agents memory store and answers from there.